**Updating the inline keys on our Anthropic issuer by hand at every SPIRE rotation is wearing us out, and we'd prefer not to publish a discovery endpoint. Can this be automated?**

Yes. Configure a BundlePublisher plugin on SPIRE Server: `aws_s3`, `gcp_cloudstorage`, or `k8s_configmap`. Set `format = "jwks"` on it. On every rotation, the plugin pushes the JWT signing keys to that external storage.

Publishing is the first half of the job. The second half is updating the inline keys of your Workload Identity Federation issuer through Anthropic's Admin API, so that the JSON Web Key Set (JWKS) used to validate tokens for the Claude API stays current. With both steps in place, no public discovery endpoint needs to be exposed.